# Runbook: ending unfinished turns after an unpause

**Scope:** self-hosted Claude Managed Agents. **Role required:** administrator.

## Why this procedure exists

A session has an unfinished turn when its last model call failed or came back empty. The next message can cause the server to repeat that call, which lets the agent use tools before it has read the new message. A late or duplicate tool result can also restart a failed call. Archiving the session avoids both outcomes. For sessions you keep, hold back your applications and your own workers, unpause the agent, and run the steps below.

## Which sessions

Cover every session of the agent that hasn't ended. Add the sessions of coordinators that use the agent as a subagent and aren't paused.

## Steps per session

1. Send a `user.interrupt` event with nothing else in the request. This closes open tool calls, though the agent can then respond to an earlier message and call tools.
2. Wait a few seconds and read the session's status.
3. List the session's events newest first by setting `order` to `desc` (`Order` in C# and Go).
4. Repeat from step 1 until one of these holds:
   - The session is `idle`, and no `session.thread_status_running` event is newer than your last interrupt.
   - The session is `idle`, and its newest `session.status_idle` event has a `stop_reason.type` of `budget_reached`.

## Sessions stopped at their budget

The second condition leaves a turn that can resume if anyone raises or removes the budget. When that must not happen, copy the session's files and then archive it. No new pause is needed, but archiving is irreversible and the session can lose `/workspace`.

## Finish

Start your applications and workers again only after the last session is done.